**How to give the agent team a tool of your own**

Out of the box, the Python agent team in the Claude Cookbook recipe "Multi-agent teams under latency pressure and budgets" works only from the model's own knowledge, because `TASK_TOOLS` is an empty list and `make_task_handlers` returns an empty dict. You fill in both.

1. Describe the tool in `TASK_TOOLS`. Every agent, the lead and each helper, gets these definitions. Build them with the `tool` function that also defines the coordination tools such as `send_message`.
2. Implement it in `make_task_handlers(hub)`. The handlers are created fresh for each run and returned as `{tool name: async fn(agent, input) -> str}`. The `agent` argument is the caller's name, such as "lead" or "helper2".

```python
def tool(name: str, description: str, properties: dict, required: list[str]) -> dict:
    schema = {"type": "object", "properties": properties, "required": required}
    return {"name": name, "description": description, "input_schema": schema}

TASK_TOOLS = [
    tool(
        "lookup_record",
        "Look up one record by its key in the records system. Takes a few seconds.",
        {"key": {"type": "string"}},
        ["key"],
    )
]

def make_task_handlers(hub: Hub) -> dict:
    async def lookup_record(agent: str, args: dict) -> str:
        return await records.get(args["key"])  # your own code goes here

    return {"lookup_record": lookup_record}
```

The `hub` argument is the `Hub` object that holds one run's shared state: an inbox and an `asyncio.Event` per agent, each agent's status, the run's `log`, and `usage`, which counts task-tool calls per agent. It also names helpers in sequence (`helper1`, `helper2`) through `new_helper_name`.

A tool like `lookup_record` is client-side, and that helps the team's shared clock, a line such as `[elapsed 252s]` added to each request. Every client-side call hands control back to your harness, so the next request carries an updated line.